An old Enterprise Frontier Safeguards (EFS) key or bucket has to remain working in Google Cloud after its setting is replaced, removed, or turned off. This applies to the Cloud KMS keys and Cloud Storage buckets set for EFS, in beta on Google Cloud's Agent Platform. The access that the customer granted must stay in place too, because Anthropic still needs the key or bucket for data already stored.